Which deployments of a screenplay-feedback tool can shorten long chats without invalidating the reasoning in recent turns? The team runs on Microsoft Foundry and is adding Amazon Bedrock.

The fit is on-demand compaction, beta `compact-2026-09-04`. Its append-only form keeps `thinking` blocks in the kept turns valid. That form exists on the Claude API, Claude Platform on AWS, Google Cloud Vertex AI, Microsoft Foundry and Claude in Amazon Bedrock (`bedrock-mantle`), so both platforms qualify.

Platform support is only half the check, because the models differ by platform. Any model that the docs don't list for a platform should be treated as unsupported there. On Amazon Bedrock, that applies to Claude Fable 5.2, Claude Mythos 5.2 and Claude Mythos 5.1. The Availability section at `https://platform.claude.com/docs/en/build-with-claude/compaction-thinking-blocks` names the pairings. The beta header goes on the compaction request and every request carrying the block.